**The `rationale` field of the `zoom-general` handoff contract**

`rationale` is a field of the handoff contract, the JSON routing decision described in the `zoom-general` routing reference of the partner-built Zoom plugin (anthropics/knowledge-work-plugins). It is an array of strings that records the decision in three forms: `primary=<skill>`, `signals=<JSON of detected signals>` and `chained=<comma-separated skills>`. The TypeScript example router builds it like this, writing `none` when no skill is chained:

```ts
const rationale = [
  `primary=${primarySkill}`,
  `signals=${JSON.stringify(signals)}`,
  `chained=${chainedSkills.join(',') || 'none'}`,
];
```